**The `models` block in the Claude apps gateway**

A Claude apps gateway deployment is configured by one YAML file, `gateway.yaml`. Inference requests go to *upstreams*, the configured providers such as Anthropic, Amazon Bedrock or Microsoft Foundry, and one model can have a different ID on each. The `models` block is an admin-curated list that the gateway serves at `/v1/models` and uses to translate model IDs per upstream.

The block is optional in general. It is required for non-US and AWS GovCloud (US) Amazon Bedrock regions, for Amazon Bedrock provisioned-throughput ARNs, and for Microsoft Foundry deployment names.

```yaml
auto_include_builtin_models: true
models:
  - id: claude-opus-4-8
    label: Claude Opus 4.8
    upstream_model:
      anthropic: claude-opus-4-8
      bedrock: us.anthropic.claude-opus-4-8   # or an inference-profile ARN
      foundry: your-opus-deployment-name
```

An entry can also carry a `description`, which appears in clients that surface it. Every key under `upstream_model` must equal the `name` of a configured upstream, and that name defaults to the provider name. A key with no matching upstream fails boot, so a deployment without Foundry drops the `foundry` line.

With `auto_include_builtin_models: false`, the gateway exposes only the listed models. The `fable` alias resolves to `claude-fable-5` for developers signed in to the gateway, so it then needs a `claude-fable-5` entry. Without one, messages fail with an error that starts with `API Error: 400 model claude-fable-5 is not in the operator's model allowlist`.

Order matters too. When the list includes an Opus, developers get the newest one listed by its built-in ID, from Opus 4.7 on, and the same rules cover Sonnet from Sonnet 4.6 on. Newer versions go first, or Claude Code can skip them. A default model, a policy or an upstream's own `models` list can still change the result.